Prompt caching works for Claude on `bedrock-runtime`, the Amazon Bedrock endpoint behind the `InvokeModel` and `Converse` APIs, in one of its two forms. The supported form relies on explicit cache breakpoints that the developer places in the request. The other form, automatic prompt caching, is switched on through the top-level `cache_control` field, and `bedrock-runtime` does not support it. Code written around that top-level field has to be changed to explicit breakpoints for this endpoint.